Some agent sessions call for exhaustive treatment of each substantive request, with the model first exploring a task on its own and then splitting it among parallel subagents as its default behavior. At other times the tool that launches those subagents should be used only when an individual request opts in. On the Claude API, the session-level switch between these two states is called an orchestration mode.